**The auto mode classifier and critical-path removals in Claude Code**

The classifier is the model that reviews actions in your place when Claude Code runs in `auto` permission mode. In certain `auto` sessions it can approve or block some critical-path `rm` commands whose target Claude Code has no way to check ahead of time, for example `rm -rf "$DIR"/*`. A critical-path removal is a delete that Claude Code treats as dangerous, such as `rm -rf ~`. When the classifier doesn't decide one, the permission mode sets the default outcome. An ask rule or a `PermissionRequest` hook can alter that default in some modes.